**Help desk thread (example): "Can our Azure team package its own proposal workflow for Claude?"**

*Question, late November 2025.* Our company pays for cloud services through Azure. We want Claude to build sales proposals in PowerPoint following our house process. Is that possible without leaving Azure billing?

*Reply.* Yes. Claude in Microsoft Foundry launched on November 18, 2025. It brought Claude models to Azure customers with Azure billing and OAuth authentication, and it offered the full Messages API. Agent Skills were on the list of features accessible there at launch, along with tool use, the Files API, PDF support, extended thinking, and prompt caching with both the 5-minute and the 1-hour option.

*Follow-up.* What exactly is a Skill?

*Reply.* A Skill is an organized folder holding instructions, scripts, and resources. Claude loads it dynamically in order to carry out a specialized task. Agent Skills were released as a beta, identified as `skills-2025-10-02`, on October 16, 2025.

*Follow-up.* Do we write one ourselves, or is there a ready-made one?

*Reply.* The October release had both kinds. Anthropic-managed Skills came prebuilt for PowerPoint (.pptx), Excel (.xlsx), Word (.docx), and PDF files, which covers working with the slide format. Custom Skills were the ones developers uploaded through the Skills API, at the `/v1/skills` endpoints, to package domain expertise and organizational workflows. Your proposal process fits that second kind.

*Follow-up.* Is there a prerequisite we could miss?

*Reply.* Skills required the code execution tool to be enabled. That condition applied to the prebuilt Skills and to custom ones alike, so confirm that the tool is switched on before testing either.